Whenever her admin commands begin failing with 401, a developer at a theater seating-chart company closes the terminal and repeats the whole sign-in from scratch. It works, but it is more than the problem usually needs.

The Claude Platform Admin API token that an interactive `ant` CLI sign-in exports into `ANTHROPIC_AUTH_TOKEN` is short-lived, and nothing renews it in that variable. The first remedy is a single command, which gets a new token if the old one has expired:

```bash
export ANTHROPIC_AUTH_TOKEN=$(ant auth print-credentials \
  --profile admin --access-token)
```

Only if requests still return 401 does she sign in again, and then she reruns the export. The login should be the same `ant auth login` command she used originally: `ant auth login --profile admin --admin`, or the version with `--scope "org:admin"` if that was how she got in.